**I assumed the Managed Agents beta header was only a thing on Anthropic's own API. If I send session events through AWS or Google Cloud, I can drop it, right?**

Keep it. Send Events for Claude Managed Agents (`POST /v1/sessions/{session_id}/events`) is a beta endpoint, and Anthropic's examples for all three platforms, the Claude API, Claude Platform on AWS and Google Cloud (Anthropic managed), include the same pair of headers:

```bash
-H 'anthropic-version: 2026-10-21' \
-H 'anthropic-beta: managed-agents-2026-04-01'
```

What changes between those platforms is the URL, the way you authenticate and how the workspace is identified. The beta value `managed-agents-2026-04-01` and the version value `2026-10-21` are identical in every one of the three examples.